An agent that made 12 to 33 searches per task (refused attempts included) had no tool fees in its reported cost, since the search and fetch tools belonged to the evaluation harness and carried no charge. A figure such as $1.11 USD per task for Claude Sonnet 5.5 at `high` effort, over all 50 tasks, therefore reflects model tokens alone, read from usage records and priced at list. Anthropic priced its DeepResearch Bench II research runs this way.